Three new hires start on Monday, a partner company is waiting for a dataset, and a manager has asked who changed what last week. The data team lead at a furniture manufacturer handles all of this on Oracle AI Data Platform (AIDP), and he wonders whether the assistant his engineers use for queries can help with administration as well.

It can, if that assistant is the Oracle AI Data Platform Workbench Engineer Agent, the Claude Code plugin made by Oracle. Alongside its SQL and pipeline work, the plugin governs the platform. Its marketplace listing names four areas: roles, the credential store, Delta Sharing and audit logs.

Roles are the area for the new hires, Delta Sharing for the partner's dataset, and audit logs for the manager's question. As with the rest of this 37-skill agent, he works with these areas in natural language.